**Getting a number mid-discussion without writing SQL**

A team debating a metric in a channel often wants the actual figure before the conversation moves on, and the person who wants it may not know SQL. That person can ask in the thread and get a chart back in the same place, as can every other member of the channel. The product that makes this possible is Claude Tag, and the condition is that it has been connected to the team's data warehouse.